# Questions about an inactive advisor in Claude Code

**Where does Claude Code tell me that my advisor model is too weak for the main model?**

That depends on the kind of session. Interactively, you can get this notification:

```text
Advisor will not activate on the main model (advisor is less capable). Subagents may still use it and may use more tokens · /advisor
```

A non-interactive launch with the `--advisor` flag writes a warning to stderr, as long as the run is not a background session:

```text
"<advisor>" cannot advise "<main model>" (the advisor must be at least as capable as the main model). The advisor will not be used for the main model.
```

**Does that stderr warning abort the run?**

No. The run begins regardless, and the main model works without the advisor.

**I started an interactive session and never saw the `cannot advise` line. Why?**

Interactive sessions record that particular warning in the debug log and nowhere else.

**How do I make the advisor apply to the main model?**

Change one side of the pair. Either pick an advisor with a higher rank, or switch the session to a main model with a lower rank.

**Is there a reason to keep a lower-ranked advisor?**

Yes, when subagents benefit from it. Any subagent whose model the advisor can advise may go on using it while it stays set. As the notification says, this may use more tokens.